A utility company's outage-response channel in Slack already has Claude configured the way operators like it. The infrastructure team wants the channel under Terraform without retyping the settings or risking their loss.

Importing does that. With Anthropic's Terraform provider, the team adds an `import` block in place of a resource block. The ID it needs is the channel's Claude Tag ID, which begins with `slch_`. That is a different value from Slack's own channel ID, so the team finds it first.

```hcl
import {
  to = anthropic_beta_claude_tag_slack_channel.incidents
  id = "slch_011CZkZmRt4vNq8sHbYw2KdX"
}
```

Next comes `terraform plan -generate-config-out=channel.tf`, which writes a resource block containing the stored settings, followed by a review and `terraform apply`. The provider works through the Claude Tag API, in beta for Claude Enterprise organizations only.